**Q: I'm new to writing variance commentary. Is there a set layout Claude follows in Anthropic's finance plugin?**

Yes. The variance-analysis skill in the finance plugin, part of Anthropic's knowledge-work-plugins repository, gives Claude this template for each narrative:

```
[Line Item]: [Favorable/Unfavorable] variance of $[amount] ([percentage]%)
vs [comparison basis] for [period]

Driver: [Primary driver description]
[2-3 sentences explaining the business reason for the variance, with specific
quantification of contributing factors]

Outlook: [One-time / Expected to continue / Improving / Deteriorating]
Action: [None required / Monitor / Investigate further / Update forecast]
```

The headline gives the size, direction and comparison basis of the variance. The Driver part explains and quantifies the business reason. Outlook and Action each offer four options. The skill states that it does not provide financial advice and that qualified financial professionals should review analyses before they are used in reporting.